The `schedule-email-campaign` skill belongs to Email Marketing for GoHighLevel, a MakeBox plugin in the Claude marketplace. It schedules or sends an email campaign in GoHighLevel, and it does so after first showing four things: the exact subject, the sender, the audience along with its size, and the date together with the time zone.